**After a stolen-laptop incident we forced a Claude Enterprise member out via the Admin API. How do I confirm afterward that it went through?**

Have an owner download the audit log export in claude.ai and search it for `org_user_trusted_devices_revoked`. Each sign-out that completes through the Admin API's sign-out request (in beta) is recorded under that event. The **Sign out everywhere** action on the Members page records the identical event, so the event name covers both routes. Only completed sign-outs are written to the audit log. A request that stops partway leaves no entry there; if your organization has the Compliance API, such a request shows up in its Activity Feed with `completed` set to `false`.